Sofia wants commits made in Claude Code cloud sessions on her team's servers to carry a trailer naming whoever started the session. A teammate suggests using the same email to decide who gets deployment credentials.

In Claude Code self-hosted environments (public beta on Team and Enterprise plans), the wrapper script that the runner starts in place of the Claude Code binary receives `CCR_SESSION_ACCOUNT_EMAIL`, the session creator's email. The runner pulls it from the session token's `act.email` claim without verifying the signature. That is fine for labelling, so Sofia's commit trailer is a good use. The teammate's idea needs more: when the email gates credential issuance, verify the token and read the claim from the token itself.

The value is personally identifiable information and should be treated that way. It is also unset when the token carries no creator email, for example in sessions created by the organization's service identity.